**I do frontend work and I'm thinking of restyling the Claude Financial Data Analyst. I'm assuming the charts are Recharts and the styling is Tailwind. Did I guess correctly?**

Both guesses are correct. In Anthropic's Claude Financial Data Analyst quickstart, Recharts handles data visualization and TailwindCSS is part of the frontend stack. The app is built on Next.js 14 and React, and it uses Shadcn/ui components. PDF.js is also listed on the frontend side, where its job is PDF processing; the app accepts regular text PDFs as uploads, though not scanned ones. Those six technologies are the complete frontend list in the project's README.